A backend developer at a design agency is writing a small function that takes a departing employee off the agency's organization. He is unsure what the function has to accept as input and where that value belongs in the request.

The Claude API's Remove User endpoint, `DELETE /v1/organizations/users/{user_id}`, has a single path parameter. It is named `user_id`, its type is string, and it holds the ID of the User to remove from the organization. Being a path parameter, it goes into the URL itself. A User ID looks like `user_01WxYzAbCdEfGhJkMnPqRsTu`, so the finished URL for that User is:

```
https://api.anthropic.com/v1/organizations/users/user_01WxYzAbCdEfGhJkMnPqRsTu
```

His function therefore needs one string argument for the path, which it places at the end of the URL before sending the DELETE request.